**Protecting a plugin's connection to a remote MCP server**

To keep network traffic between a Claude Code plugin and a Model Context Protocol (MCP) server secure, the connection should always run over HTTPS or over WSS, the secure form of WebSocket. SSL certificates are to be validated, and that verification step must not be skipped. Any tokens involved belong in secure storage. These four rules make up the network security guidance in "MCP Server Types: Deep Dive", the server types reference that ships with the mcp-integration skill in the plugin-dev toolkit (anthropics/claude-plugins-official).